# Design note: where a CMEK key applies on Claude Platform and Claude Enterprise

An Azure Key Vault key used as a customer-managed encryption key (CMEK) has a different reach in each product, and that shapes the rollout.

**Claude Platform attaches keys to workspaces.** After a key has been added and verified, an Organization Admin selects a workspace on the Claude Console's Data retention page and chooses the key under **Encryption key**. The sequence is **Save**, a checkbox confirming that the CMEK documentation has been read, and **Confirm**. The workspace must retain data, and a new one is ideal because existing data stays under Anthropic's key.

Organizations with legacy zero data retention (Legacy ZDR) have extra steps to plan for. The **Encryption key** setting stays hidden until **Standard data retention** is selected for the workspace, and the admin has to click **Accept** on the data retention terms after saving.

There are two signs of progress. **Workspace settings updated.** appears in the Console after confirmation. Anthropic's calls to the key show in the cloud provider's audit log once the key takes effect. On Azure, that trail depends on the vault having a diagnostic setting for the `AuditEvent` log category.

**Claude Enterprise applies one key to everyone.** CMEK there is organization-wide, with a limit of a single key. All users see some features turned off or changed when it is added, so testing belongs in a separate organization.

In both products the step is final: the key can't be removed or replaced afterward.